**We're on a 2.x release of the Anthropic Java SDK. Aren't our requests on the newest Claude API version anyway?**

*I figured the server always hands you the latest.*

No. Each request to the Claude API uses an API version, and with the Java SDK that version is tied to the SDK's major version: your requests use whichever API version was current when that major version was released. Version 3.0.0 was the first to use `2026-10-21`, so a 2.x release predates it.

Moving to a newer API version means upgrading to a new major version of the SDK. A 3.x dependency in Gradle looks like this:

```kotlin
implementation("com.anthropic:anthropic-java:3.27.0")
```

Minor updates inside one major version leave the API version where it was.